When a code generation task calls for one very long response in a single turn, the `max_tokens` cap bounds what can come back. From March 30, 2026, that cap could be 300k under three conditions: the request went through the Message Batches API, the model was Claude Sonnet 4.6 or Claude Opus 4.6, and a beta header was included. Long-form content and structured data were other intended uses. The header to send was `output-300k-2026-03-24`.